**Archiving, starring, marking and labeling mail from a listener**

Changing a message from inside a listener's handler in the email-agent demo (Anthropic's claude-agent-sdk-demos repository, TypeScript) takes one awaited call. Archiving uses `archiveEmail(emailId)`. Stars are set with `starEmail(emailId)` and cleared with `unstarEmail(emailId)`. Read state changes through `markAsRead(emailId)` and `markAsUnread(emailId)`, and labels through `addLabel(emailId, label)` and `removeLabel(emailId, label)`. None returns a value beyond `Promise<void>`. This example passes the email's `messageId` as the identifier:

```typescript
await context.addLabel(email.messageId, "client-sent");
```

These methods belong to `ListenerContext`, the type of the handler's `context` argument.